**Briefing: the Gabbiere plugin**

Gabbiere is a plugin listed in the Claude marketplace on claude.com and made by GLP Labs. Its listing states the plugin's purpose in a single line: "What the AI is doing, in plain words, under every action." The same line appears in Italian beside the English, as "Cosa fa l'AI, in parole semplici, sotto ogni azione." According to that description, the plugin shows a plain-language account of what the AI is doing beneath each action.

*Developer status.* The developer tier shown for Gabbiere is Verified. In the Claude marketplace, Verified plugins come from developers whose identity Anthropic has verified, so the label on Gabbiere is a statement about the identity of its developer, GLP Labs.

*Category.* The marketplace files Gabbiere under "Claude history", which is the only category that the listing names.

*Contents.* Under the heading "What's included", where a plugin's components are listed with their types, Gabbiere has one entry. It is named `register.tsx`, and its component type is Hook. No other component is listed alongside it.

*Access.* The listing is at https://claude.com/marketplace/plugins/gabbiere and carries an "Add to Claude" link, which opens in a new tab.